One heavy user cannot drain a colleague's allowance under group-based limits in Claude Enterprise. If two members inherit a $500 limit from their group and the first reaches it, the second is still measured only against what the second has spent. There is no pooled budget for the pair to use up together. This follows from how the Spend Limits API defines a group spend limit: a per-member default, with every inheriting member gated on their own spend.